Rafael administers a nightly agent that sorts incoming files within a single shared folder. It runs on the Claude Agent SDK with no one approving its steps, and it touches nothing outside that folder. He wonders whether the instructions Claude Code uses would suit it.

Claude Code's system prompt, available in the SDK as the `claude_code` preset, assumes a human is in the loop and that a full toolset is available. An agent that runs autonomously without a person approving each step, or one that works on a narrow set of resources, has a different permission model. Rafael's agent is both, so it calls for a custom prompt string in `system_prompt` (Python) or `systemPrompt` (TypeScript). He must then supply the tool guidance and safety instructions it needs.

Unattended coding automation, such as a CI job fixing lint errors, is different and still fits the preset.